**Where the Zoom plugin's Video SDK endpoint list comes from**

A developer who wants Zoom Video SDK methods and paths that match Zoom's own specification can trace them to the Zoom API Hub OpenAPI JSON at `https://developers.zoom.us/api-hub/video-sdk/methods/endpoints.json`. The `paths` object of that JSON supplies the endpoint tables shipped with the partner-built Zoom plugin in anthropics/knowledge-work-plugins. The mirror lives at `partner-built/zoom-plugin/skills/rest-api/references/video-sdk-api.md`, a file that presents itself as the authoritative inventory of Video SDK endpoints.